**Putting Claude requests under your handler's span**

To see a Claude request as a step within your own request handler or background job, make your span the current one while the Anthropic Python SDK (whose OpenTelemetry tracing is in beta) sends the request. The resulting trace looks like this:

```
answer_question  [INTERNAL  UNSET  0.93s]
    anthropic.messages.create  [CLIENT  OK  0.93s]
```

`UNSET` on the parent is harmless: it means the application assigned no status, and backends count it as success. The nesting comes from wrapping the call in `start_as_current_span` on your OpenTelemetry `tracer`:

```python
with tracer.start_as_current_span("answer_question"):
    client.messages.create(
        model="claude-sonnet-5-5",
        max_tokens=200,
        messages=[{"role": "user", "content": "Why is the sky blue?"}],
    )
```